**My employer pays for the claude.ai Team plan, and engineering also has a Claude Console organization. Does being on Team block us from usage reporting entirely?**

No. The Admin API isn't available to organizations on the claude.ai Team plan, so the Team organization can't call the legacy Usage and Cost API, whose endpoints are part of the Admin API. A company that has a Claude Console organization can use the Admin API with that organization, though, so engineering's Console organization is the one to work with.

Check that it really is an organization. An individual Claude Console account can't create an Admin API key. Such an account first has to set up an organization on the Organization settings page in the Claude Console.